**Q: I'm new to Claude Managed Agents. I get what an agent is, but what's a "deployment"? Aren't they the same thing?**

They're related but distinct. In Claude Managed Agents, a beta feature of the Claude API, a deployment is a configured instance of an agent. Its job is to bind the agent to everything needed to run it autonomously:

- an environment
- credentials
- initial events
- a schedule, which is optional

As an example, a deployment named "Daily order report" points to an agent, an environment and a vault. Its initial event is the user message "Compile yesterday's orders into report.md.", and its cron schedule is set for weekday mornings. You can inspect how a deployment is configured with `GET /v1/deployments/{deployment_id}`.